**What AI Fluency for Scientists (beta) teaches**

AI Fluency for Scientists (beta) on Claude Academy sets three learning outcomes. By the end, learners can get help analyzing sensitive data without sharing the data itself. They can ask for answers they are able to check, with the code, the assumptions and the sources shown. They can also hand off a whole workflow to AI and test whether the result deserves their trust.